The write-up of her customer interviews has just arrived, and Ingrid, a consultant for a hotel chain, sees that one finding is too thin. She also needs slides for Monday and a plan for the questions left unanswered.

Her next moves are covered by the final step, review and extend, of the synthesize-research skill in the product-management plugin of Anthropic's anthropics/knowledge-work-plugins repository. After generating the synthesis, Claude is told to ask whether any findings need more detail or different framing, and that is where Ingrid raises the thin one. The skill also has Claude make three offers:

- Specific artifacts: persona documents, opportunity maps and research presentations.
- Follow-up research plans for open questions.
- A draft of product implications, meaning how the findings should influence the roadmap.

The presentation and the follow-up plan she needs are both on that list.